**Q: I just joined an advisory firm that uses the Claude for Financial Advisors plugin. What does the prospect intake skill give me when it's done?**

The `/prospect-intake` skill in Anthropic's Claude for Financial Advisors plugin takes the account files a new prospect hands over, such as statements, exports and screenshots, and cleans and normalizes them into one consolidated view. From that view it returns three things. The first is a plain-English prospect summary that the prospect can read. The second is a detailed analyst handoff, which the firm's analysts use to build the full proposal. The third is a friendly "what to expect" memo that keeps the prospect engaged in the meantime, and it is offered as an email draft on approval.